**Q: I'm new here. Our team has a Claude Console organization for API work. Can we use it to call the endpoint that lists plugin marketplaces?**

No. The Plugins API, which includes List Plugin Marketplaces (`GET /v1/organizations/plugin_marketplaces`), is open to Claude Enterprise organizations only. A Claude Platform organization, the kind managed in Claude Console, doesn't have access.

There is a second exclusion to check. Organizations with HIPAA readiness enabled can't use the Plugins API either, so being on Claude Enterprise doesn't guarantee availability. The call needs a Claude Enterprise organization without HIPAA readiness enabled, along with an accepted credential, such as an Admin API key with the `read:plugins` or `read:org_audit` scope.